A database engineer heard that her company planned to roll out AI agents to every department, and the budget covered only the agents themselves. She looked for a precedent for spending on the data layer as well. monday.com supplies one. Anthropic's August 20, 2026 article reports that alongside its agent layer, monday.com invested in monday DB. The purpose was to let its data infrastructure support the volume, speed, and complexity of agents operating across an organization. This investment sits under the team's lesson that capability needs infrastructure to match, which holds that the backend has to stand up at enterprise scale. The engineer cited the case and listed volume, speed, and complexity as the three demands to plan for.